So far, the Java backend of a plant-nursery delivery app has attached a single GitHub project to each agent run. A new feature calls for a collection of projects, and the developer wonders whether the same objects can simply be dropped into a `List`.

The Anthropic Java SDK for Claude Managed Agents (beta namespace) shows two forms. For one repository, `.addResource(...)` on `SessionCreateParams.builder()` takes a `BetaManagedAgentsGitHubRepositoryResourceParams` as it is. For a list of repositories on one session, each element is first wrapped in `SessionCreateParams.Resource.ofGitHubRepository(...)`.

```java
var repo = BetaManagedAgentsGitHubRepositoryResourceParams.builder()
    .url("https://github.com/org/repo")
    .mountPath("/workspace/repo")
    .authorizationToken("ghp_your_github_token")
    .build();

// Passed directly
var builder = SessionCreateParams.builder().addResource(repo);

// Wrapped, as a list element
var resources = List.of(SessionCreateParams.Resource.ofGitHubRepository(repo));
```

The repository parameters are built identically in both cases, and only the wrapping differs.